**Local transcripts and database rows are cleaned up separately**

An application that uses the Claude Agent SDK for Python with the Postgres reference session store, `PostgresSessionStore`, has two retention paths to think about. Rows in Postgres stay until you remove them, because the example adapter never deletes them on its own. Transcripts on local disk, stored under `CLAUDE_CONFIG_DIR`, are swept independently of the database. What governs that local sweep is a setting of the CLI named `cleanupPeriodDays`.